**Q: We keep a blocklist of about 200 spam sites for web search in the Claude Messages API. Can I paste the whole thing into my Managed Agents config?**

No, it won't fit. In Managed Agents (Beta, header `managed-agents-2026-04-01`), each `blocked_domains` or `allowed_domains` list on the toolset's `web_search` or `web_fetch` entry is capped at 64 domains. That cap is one of the ways Managed Agents differs from the Messages API.

Trim the list to 64 entries or fewer. Alternatively, if the agent needs only a small set of sites, name them in `allowed_domains`, which limits the tool to those hosts.

While you edit, look for non-ASCII characters. The Messages API accepts Unicode entries, though it recommends against them, but Managed Agents requires every domain to be ASCII.